Two colleagues at a venture fund are each reviewing a drug. One looks at a lung cancer therapy aimed at patients with a particular mutation; the other looks at a treatment for a rare disease that several companies attack in very different ways. They ask why their competitor reports are laid out differently.

Both reports follow the synthesis phase of asset-comps, from the anthropics/life-sciences GitHub repository, which picks a framework by how the disease is treated. For oncology with biomarkers, the map is organized by patient segment, such as EGFR-mutant, ALK-positive or KRAS G12C, because competition occurs within segments. For a rare disease with multiple approaches, it is organized by mechanism class, such as small molecule, mAb or gene therapy, so that different approaches to the same endpoint can be compared. The cancer report therefore groups by biomarker, and the rare disease report groups by type of therapy.